**Following "restart" steps on runners that can't be restarted**

Sofia is working through the preparation for Claude Code auto mode's checks moving to the server, due before February 16, 2027. The procedure ends with a restart, but her machines are short-lived: one boots for each queued session. They are on-demand runners in a Claude Code self-hosted environment (public beta on Team and Enterprise plans), started by her `spawn-runner` hook.

For on-demand runners the procedure is adapted in two ways. First, she makes the changes, such as the newer Claude Code version and the edited variables, in the image and the environment variables that the `spawn-runner` hook uses. Second, she doesn't restart any running runner, since an on-demand runner's work order is single-use. Wherever a step says to restart, she starts a new session on a newly started runner instead.